"I told it to stop five minutes ago, so why does it still say running?" The question comes from a developer whose agent builds flashcard decks for a language-learning app. She wants to shelve the session and keep its transcript.

Her agent uses Claude Managed Agents (beta) on Claude Models on Google Cloud (Anthropic managed), and she did send `user.interrupt`. That event normally moves a session to `idle`, but a workflow run can keep it `running`, and an interrupt ends no workflow run.

If the agent has runs open, she also sends a `user.message` asking it to stop them. Then she waits for `idle`, because a running session cannot be archived or deleted. Archiving keeps the history and blocks new events, which fits her goal. Deleting is permanent and removes the record, events, and sandbox. Revoking Google Cloud access is no shortcut, as it does not stop the session.